**Q: I've signed off Step 1 with the code-migration skill from Anthropic's Claude Code Migration Kit. My understanding is that I have to put the settings file in place myself before the stress test. Correct?**

Correct. After Step 1 (the map and the rules) is signed off, the skill tells Claude to confirm that the human has installed `.claude/settings.json` from `templates/settings.json`, and never to install it itself. Claude then runs `prompts/03-stress-test.md`, which verifies the installation. One check comes first: Claude looks at the rulebook's §0 posture, because a redesign migration makes the bakeoff invalid and calls for adversarial design-doc review instead.